The Zoom Video SDK command channel, used for custom messages between participants, has four limits according to the Web command channel example in the Zoom plugin of Anthropic's knowledge-work-plugins repository. The maximum rate is 60 messages per second. The recommended maximum message size is about 1KB. Reliability is best effort, so delivery is not guaranteed. Scope is restricted to the same session.